Porting a cached workload from Claude in Microsoft Foundry to Claude Platform on AWS does not change how long the prompt must be, as long as the model is the same and is offered on both. That also holds for the Claude API and Claude Models on Google Cloud (Google managed). A move to Amazon Bedrock (`bedrock-mantle`), which AWS operates, calls for checking Bedrock's own prompt caching documentation for thresholds, failure behavior and usage field names. The threshold in question, set per model at 512, 1,024, 2,048 or 4,096 tokens, is the minimum cacheable prompt length.